**The grant is a short-lived JWT, so does the session data disappear quickly too when an agent uses workload authorization grants?**

The two lifetimes are unrelated. A workload authorization grant (beta, Claude Managed Agents) is a short-lived signed token that identifies an agent and your organization to an MCP server's authorization server. The session in which the agent works is a stateful resource, and its transcript persists until you delete it.

The feature is also not eligible for zero data retention (ZDR). A single exception exists: self-hosted Managed Agents under Legacy ZDR. If you want a session's transcript gone, delete it yourself, because the expiry of a grant doesn't remove it.